`response.result().succeeded()` and `response.result().errored()` lead to the two payloads of a Claude Message Batches API result in the Anthropic Java SDK, where `response` is a `MessageBatchIndividualResponse`. A succeeded result holds a message; loop over `message().content()` and read each text block with `text.text()`. An errored result gives its error through `failed.error().error()`.

```java
response.result().succeeded().ifPresent(ok ->
    ok.message().content().forEach(block ->
        block.text().ifPresent(text -> System.out.println(text.text()))));
response.result().errored().ifPresent(failed ->
    System.out.println(failed.error().error()));
```